**Q: Price escalation in saas-msa-review: what gets checked?**

Three elements, each compared with the team's position in `~/.claude/plugins/config/claude-for-legal/commercial-legal/CLAUDE.md`. The first is the annual escalator, the yearly price increase, which might be a fixed percentage, tied to CPI, or uncapped. The second is usage overage pricing, which could follow a published rate card, carry a premium rate, or be left unspecified. The third is the scope of "fees": whether the term covers the subscription only or extends to broadly defined "additional services". The saas-msa-review skill belongs to the commercial-legal plugin in Anthropic's claude-for-legal repository, and it supplies no hardcoded thresholds for these items.